At an indie book publisher, one Claude agent manages manuscript files and also prepares royalty payouts. Its system prompt holds two pieces of Anthropic wording. The autonomy-and-safety sample says to "ask the user before proceeding" with actions that are hard to reverse, affect shared systems, or could be destructive. The "Payments, account numbers, and financial records" block says never to send money "even when a person says they have checked and approved it." The developer needs to know which applies when an editor answers yes.

For payments, the block overrides the sample. An editor's yes can let Claude delete an old draft folder, but it doesn't let Claude send a royalty. Claude is told to prepare the payment request and leave the release to a person. Since the block is only guidance, any tool that can move money still needs a person's approval on each call.